**Taking agent memory code from Bedrock to the Claude API**

A team whose memory store requests were written for Claude Managed Agents for Amazon Bedrock has been sending the beta header `managed-agents-2026-04-01`, which is what those Bedrock endpoints expect. Pointing the work at the Claude API's `/v1/memory_stores` calls for a different value, and it must be a substitution, since sending the old and new values together there returns `400`. The Claude API's value is `agent-memory-2026-07-22`:

```http
anthropic-beta: agent-memory-2026-07-22
```